**Can I just drop a plugin folder somewhere and have Claude Code find it, no marketplace involved?**

Yes. Save the plugin directory under `~/.claude/skills/` or under the project's `.claude/skills/`, and make sure it contains `.claude-plugin/plugin.json`, the plugin's manifest. Claude Code gives it an id ending in `@skills-dir`. The manifest's `defaultEnabled` value decides whether it is on, unless a settings file overrides that by setting `"<name>@skills-dir"` to `true` or `false`. Some cautions apply: a plugin in a repository's `.claude/skills/` loads only after a trust check and has limits on components that run code, neither of which applies under your own `~/.claude/skills/`. Claude Code doesn't scan a project's `.claude/plugins/` directory.